**How to keep a long Claude Code session going as the task grows**

A task often outgrows its starting point: it needs files from another folder, the conversation gets long, or a second approach looks worth testing. Each case has a command.

**1. Give Claude access to another folder.**

```
/add-dir ../shared-lib
```

`/add-dir <path>` adds a working directory for file access. Type part of the path to see matching directory suggestions, then press `Tab` to accept one. Two limits apply: Claude Code doesn't discover most `.claude/` configuration in the added directory, and most network paths, such as `\\server\share`, can't be added.

You can run it while Claude is responding. Once you confirm the add, Claude's next tool call can access the directory. Your `DirectoryAdded` hooks run after a successful add.

**2. Decide when automatic compaction happens.**

```
/autocompact 500k
```

Compacting summarizes the conversation to free space. The auto-compact window is how full the context window gets before Claude Code does this automatically. Pass a size such as `500k`, pass `auto` to go back to the window tuned for your model, or pass nothing to open a dialog showing the current window. The value applies to the current session and is saved to user settings. This command requires Claude Code v2.1.221 or later.

**3. Try the alternative on a branch of the conversation.**

```
/branch try-streaming-parser
```

`/branch [name]` switches you into a branch made at this point and preserves the original, which `/resume` returns to. To stay put while a copy runs as a separate background session, use `/fork`. For a side task that a subagent should report back on in this conversation, use `/subtask`.